**Q: A colleague told me Claude Code cloud sessions can only reach GitHub. We pull some code from GitLab and Bitbucket. Are those hosts blocked?**

They aren't blocked by default. The default allowlist, meaning the domains reachable when a cloud environment has **Limited** network access with **Allow package managers** checked (a new environment's configuration), covers all three services. GitHub entries include github.com, api.github.com, raw.githubusercontent.com, codeload.github.com, gist.github.com and npm.pkg.github.com. For GitLab, the list includes gitlab.com and registry.gitlab.com, and for Bitbucket it includes bitbucket.org and api.bitbucket.org. These entries describe which hosts the session can reach over the network. An organization with the unified HIPAA configuration applied should check that configuration's network access rules instead.